# Diagnosing the three Commit Commands failures: a decision guide

The Commit Commands Plugin, authored by Anthropic, lives at `plugins/commit-commands` in the anthropics/claude-plugins-official repository, and its README lists the version as 1.0.1. It supplies three slash commands for git work in Claude Code: `/commit`, `/commit-push-pr` and `/clean_gone`. The README's troubleshooting guide covers one problem for each.

**If `/commit` creates an empty commit,** the issue is that there are no changes to commit. The command builds its commit from staged and unstaged changes, so make sure you have at least one of the two. Verify that changes exist with:

```bash
git status
```

**If `/commit-push-pr` does not produce a pull request,** look at the `gh pr create` step, which runs through the GitHub CLI (`gh`). Three fixes apply when that command fails. Install the GitHub CLI, authenticate it, and ensure that the repository has a GitHub remote. On macOS the first two look like this:

```bash
brew install gh
gh auth login
```

For other ways to install, the README points to the GitHub CLI installation page at cli.github.com.

**If `/clean_gone` reports no branches,** nothing in your local list is marked as [gone], the status of a local branch that has been deleted from the remote. Update remote tracking first:

```bash
git fetch --prune
```

A branch must be deleted from the remote before it shows as [gone]. One that still exists on the remote will not carry the mark, and `/clean_gone` removes only branches that do.